"Anything in the 500s gets another try" is the rule in the networking layer of a community radio station's show-notes generator. One morning a worker loops for hours on the same reply from `auth.claude.com`, a `501`.

That status needs its own branch. Claude Platform OAuth is a Beta Service whose behavior can change, and a `501` without a string `error` in the body means Anthropic has turned the endpoint off. Don't retry it at the pushed authorization request (PAR) endpoint, the token endpoint, or the revocation endpoint. If it came from the revocation endpoint, contact Anthropic support or your account team.

Check one exception first. When the request was a refresh (`grant_type` set to `refresh_token`), a response without a string `error` follows the separate refresh-failure procedure whatever its status, and that includes `501`.